**Q: I figured I'd archive our Claude Platform MCP tunnel over the holidays and unarchive it in January, the way I do with old email threads. That works, right?**

It doesn't. Archiving an MCP tunnel on Claude Platform is permanent, so you can't bring the tunnel back afterward. MCP tunnels, which are in research preview, carry traffic to MCP servers inside your private network, and an archived one stops accepting connections right away.

You can still see the archived tunnel in the Claude Console by filtering the MCP tunnels list by **Archived** or **All**, but being listed doesn't make it usable. To have a working tunnel in January, you would create a new one with **New tunnel**, which is assigned its domain automatically and needs an active CA certificate before it can accept connections.